A warehouse-audit agent written with Anthropic's C# SDK logs a lone `401` shortly after the back end renews the retailer's token. The developer suspects the link is broken.

This is how a refresh plays out in Linked billing, the Claude Platform OAuth beta feature that gives each customer an access token of their own. Within a few minutes of a refresh, a Claude API request that still carries the earlier token gets a `401`. A client can respond by rereading the sandbox's credentials file, where the new token has been written, and sending the request with it.

The C# and TypeScript SDKs, used on their own, let that one request fail instead. The agent's code should send it once more, because the next request uses the new token.